Before her team adopted Terraform, a colleague of Hannah's at an online furniture shop had already registered a bucket with Anthropic but never got it activated. Hannah now brings that existing registration under Terraform's management and expects it to be switched on along the way.

That won't happen. The Anthropic Terraform provider, in public beta, manages External Storage (a bucket in the organization's own cloud account that Anthropic writes inference data to) through the `anthropic_beta_external_storage` resource. Creating and importing differ here. When Terraform creates the resource, it also activates the storage, which is when Anthropic checks the bucket. When Terraform imports existing storage, it doesn't activate it. Hannah should not count the import as an activation step: storage that was not yet activated is left that way by the import.